One hour is the window for opening the link that carries an Enterprise Frontier Safeguards (EFS) platform application on Amazon Bedrock over to Anthropic, and the link has to be handled like a secret. It has this form:

```text
https://portal.anthropic.com/partner-login/aws#applicationToken=<application token>
```

The placeholder is filled with the `applicationToken` that the AWS CLI returns when the application is started for the program `anthropic-efs-platform`:

```bash
aws bedrock start-trusted-access-program-account-application \
  --program-identifier anthropic-efs-platform \
  --region us-east-1
```